**Q: If the hardening check in anthropics/claude-code passes, my new workflow that calls Claude must be properly protected, right?**

Not necessarily. `.github/workflows/workflow-hardening.yml` looks at jobs that run the Claude Code action or mention `ANTHROPIC_FEDERATION_RULE_ID`. It fails when such a job breaks the egress-firewall runner protection (`runs-on: ubuntu-24.04-firewall`) or the auto permission mode protection (`--permission-mode auto`). It also fails when the network allow list in `.github/egress-firewall.yaml` is missing, is empty, is not `mode: enforce`, or names a host with `*`.

The check cannot see a job that calls Claude some other way. For that reason, the repository's `CLAUDE.md` says to check new workflows by hand too.